**Wiring up `EnvironmentWorker` with signal handling**

*Where is `EnvironmentWorker` imported from in the Python SDK, and how do I pass memory options and handle Ctrl-C?*

Import it from `anthropic.lib.environments`. This self-hosted Claude Managed Agents worker (beta) syncs memory stores at most once every 10 seconds and only logs deletions. It reads its key and ID from environment variables, and `SIGINT` or `SIGTERM` cancels the task running `worker.run()`. The `/workspace` directory must exist before the worker starts.

```python
import asyncio
import contextlib
import os
import signal
from anthropic import AsyncAnthropic
from anthropic.lib.environments import EnvironmentWorker


async def main() -> None:
    environment_key = os.environ["ANTHROPIC_ENVIRONMENT_KEY"]
    environment_id = os.environ["ANTHROPIC_ENVIRONMENT_ID"]
    async with AsyncAnthropic(auth_token=environment_key) as client:
        worker = EnvironmentWorker(
            client,
            environment_id=environment_id,
            environment_key=environment_key,
            workdir="/workspace",
            memory_sync_interval=10,  # seconds
            memory_sync_deletions="log_only",
        )
        task = asyncio.create_task(worker.run())
        loop = asyncio.get_running_loop()
        for signum in (signal.SIGINT, signal.SIGTERM):
            loop.add_signal_handler(signum, task.cancel)
        with contextlib.suppress(asyncio.CancelledError):
            await task


asyncio.run(main())
```